**Little speed gained by hurrying a physics-solving agent**

On the typical problem, a single Claude Opus 5.5 agent finished 7% sooner and 4% cheaper, yet scored 3.0 points lower; an agent team's typical time shifted by at most 3% and its score showed no clear change. The single agent's average time did fall 14%, but a lone problem explains all of it. Anthropic measured this on September 24, 2026, over 70 research-level physics problems with four attempts apiece, in a sandbox without network or search tools. The change was a sentence telling the agent that time matters plus an elapsed-time clock like `[elapsed 252s]`.